**Turning a repeated prompt into a slash command**

A prompt used again and again in Claude Code can become a command like `/foo`. Two file locations produce that command through the same mechanism:

```
.claude/commands/foo.md
.claude/skills/foo/SKILL.md
```

The first is the legacy commands path, which continues to work. The second takes its command name from the folder, and that folder can also hold templates, helper scripts and reference docs, which makes it the preferred form. Its content is plain English. This second form is a skill, the feature that commands were merged into.